For Thursday's maintenance window, an engineer at an elevator service company must submit an ordered plan. The goal is to have the pods behind the repair-history server reach Anthropic only by way of the company proxy.

Those pods belong to a running MCP tunnel for Claude Enterprise, installed with Helm, and the forward proxy was earlier added under `mcpServers` in the chart's egress policy. The plan has a precondition: the tunnel client's `doctor` check has shown that each pod uses the forward proxy, because this change removes the direct route to Anthropic. Three steps follow:

1. In `values.yaml`, give `networkPolicy.egress.anthropic` the forward proxy's IP ranges and port.
2. Remove only the forward proxy's temporary entry from `networkPolicy.egress.mcpServers`.
3. Apply the change to the running tunnel stack.

If `doctor` doesn't pass on some pod, the engineer stops, fixes the cause and runs it again before starting step 1.